A combined web search and web fetch workflow on the Claude API has four steps. Take a Messages API request to `claude-opus-5-6` with both tools enabled, citations turned on for `web_fetch`, and the prompt "Find recent articles about quantum computing and analyze the most relevant one in detail." Claude uses web search to find relevant articles, selects the most promising results, retrieves their full content with web fetch, and then gives a detailed analysis with citations.